**Troubleshooting: a Claude Enterprise role's permission list looks wrong**

These entries cover `GET /v1/organizations/rbac_roles/{rbac_role_id}/permissions`, the Admin API endpoint that lists what a custom role in a Claude Enterprise organization grants.

*A page has fewer rows than `limit`, yet `has_more` is `true`.* This is expected. The endpoint leaves out rows for features that are not enabled for your organization, which can shorten a page. Use `has_more` to decide whether to continue, and do not read a short page as the last one.

*The role gives access to many features, but the list names few of them.* Look for a row whose resource type is `organization` and whose action is `capability_access_all` or `capability_access_all_ga`. Such a row is a blanket grant, reported once instead of feature by feature. The first value means every product feature. The second means every feature not labeled beta or research preview. A report that counts only individually named features will understate the role.

*The role has `capability_access_all`, and the report assumed it includes everything.* It does not. Neither blanket action extends to model access or to the `permission_`-prefixed admin-panel permissions. `inference_hooks_inspection` is also excluded, and a role has it only when a row names it explicitly.

*The permissions are not what the team intended, and there is no update call.* Custom roles cannot be modified through the API. The `/v1/organizations/rbac_roles` endpoints only catalog your organization's roles, whether defined in claude.ai organization settings or provisioned by Anthropic, along with their permissions. Custom roles are managed in claude.ai organization settings.